In Anthropic's Claude for Manufacturing plugin, the `ncr-writeup` skill recommends containment for each location where the suspect parts on a nonconformance report (NCR) may be. Every entry has an action, an owner left blank for assignment, and an `urgency` value of `immediate`, `same_day` or `routine`. The table is sorted by that urgency, not by where the parts happen to be easiest to find. The skill notes that containment happens before anyone knows the root cause, and that its point is "to stop the bleeding."